A public library consortium is moving its old catalog software to a new framework with a Claude Opus 4.8 agent that calls tools and hands pieces of the job to subagents, which are helper agents. The developer chose `xhigh` for the effort parameter, the control that trades token spend for intelligence, but copied a small cap on output length from an earlier chatbot project. The agent has little room to work.

At `xhigh` or `max` effort, Claude Opus 4.8 needs a large max output token budget. That budget gives the model space to think and act across its subagents and tool calls. The recommended starting point is 64k tokens. The developer should replace the chatbot's small cap with 64k, run the migration on a few modules, and tune the budget from there.